For a log line that says why a grading pass ended as it did and how many tokens were reported, Claude Managed Agents (beta) supplies the data in one event per graded iteration of an outcome (a rubric-scored task). The reason is text such as "All 12 criteria met: ..." in `explanation`. The counts sit in `usage` as `input_tokens`, `output_tokens`, `cache_creation_input_tokens` and `cache_read_input_tokens`. An `id` and a `processed_at` timestamp identify and date the entry. All of these belong to `span.outcome_evaluation_end`.